For a team whose Claude calls run in a Google Cloud project, attributing those calls to end customers follows a fixed order. Profiles come first: each customer is registered as a user profile in an organization on the Claude API or on Claude Platform on AWS. The link comes second, connecting the Google Cloud project to that organization. Profile IDs are sent last. A call that returns successfully gives no assurance that its ID belonged to an actual profile. This sequence is how end-customer attribution is set up on Vertex AI.